**Plugin skills, commands, agents, hooks, monitors and themes in Claude Code**

A Claude Code plugin's skills, commands, agents, hooks, monitors and themes never invalidate the prompt cache when the plugin is enabled or disabled. The prompt cache reuses the start of a request, called the prefix, when it exactly matches content the API recently processed. Claude Code adds these components' content after the existing conversation, so the prefix is untouched. The next request pays for the added content and reads everything earlier from the cache. Other component types, such as MCP servers, follow different rules, so a plugin's cost depends on what it provides.